**`!fork` in Claude Tag**

`!fork` makes Claude Tag (Claude in Slack) start a new thread in a channel you name, using your current thread as background. Claude leaves a link in your channel so you can follow along.

```text
@Claude !fork #export-team summarize the export-flow bug for the team: what's been tried, what's decided, and what's still open.
```

Two conditions apply. The target must be a public channel that both you and Claude are in, and your own channel must be public for the fork to run.